**Q: I'm new to Tribe AI's Brand Voice plugin. What makes one of our documents count as the real, official brand guide during discovery?**

The plugin's discover-brand skill calls such documents AUTHORITATIVE: official, approved brand documentation, given the highest trust level with a weight of 1.0. Several signals point to this category. The document may be a published style guide or brand book, or it may have been written or approved by the C-suite or marketing leadership. It may sit in an official "Brand" folder or Confluence space, carry version numbers or approval dates, or be cited by other documents as "the brand guide". A file named "Acme Corp Brand Guidelines v3.2.pdf" is one of the skill's own examples.